# How to test for prefix check failures before moving to Claude Fable 5.2

Every Messages API request to Claude Fable 5.2 gets a prefix check. The check fails when you change `system`, `tools`, or earlier messages mid-conversation and then send thinking blocks back, and by default the request gets a 400 error. The test below is for code that builds the `messages` array itself.

## Run the test

1. Add the beta header:

   ```text
   anthropic-beta: thinking-binding-controls-2026-08-01
   ```

2. Set `thinking.block_binding.prefix_mismatch_behavior` to `"drop_block"`. The affected blocks are then dropped, and the session continues without that reasoning.
3. Run a session through your own code, and log `input_transformations`.
4. Fix every `prefix_binding_mismatch` entry by finding the edit behind it.

## Choose the production setting

`prefix_mismatch_behavior` has two production options on Claude Fable 5.2:

| Value | Role | What to monitor |
|---|---|---|
| `"error"` | The default | 400 errors |
| `"drop_block"` | A stopgap while you fix the edits | `input_transformations` entries |

Keeping `"drop_block"` for the long term is a poor plan, because dropping blocks can raise output tokens.

## Leave the blocks alone

Send each `thinking` block back to Claude Fable 5.2 exactly as you received it, on every turn. Empty blocks are included in that rule, so a cleanup step that filters out empty content must skip them.

One loss of reasoning has nothing to do with edits. If a router or fallback hands a conversation from Claude Fable 5.2 to Claude Fable 5.1, the older model works without the Claude Fable 5.2 blocks, since it can't read them.